`www.iana.org` passes and `file:` URLs fail under the sample URL check for Claude's beta browser toolset, which is not meant for production. Besides `about:blank`, only `http` and `https` URLs on `example.com`, `iana.org`, or their subdomains get through. Missing schemes become `https://`, backslashes become slashes because browsers read them so, and a parse failure means refusal. Python names the check `is_allowed`.

```python
import re
from urllib.parse import urlsplit

ALLOWED_HOSTS = ("example.com", "iana.org")
SCHEME_PREFIX = re.compile(r"[a-z][a-z0-9+.-]*:", re.IGNORECASE)


def is_allowed(url: str) -> bool:
    if url.lower() == "about:blank":
        return True
    with_scheme = url if SCHEME_PREFIX.match(url) else f"https://{url}"
    try:
        parts = urlsplit(with_scheme.replace("\\", "/"))
    except ValueError:
        return False
    host = parts.hostname or ""
    listed = any(host == name or host.endswith(f".{name}") for name in ALLOWED_HOSTS)
    return parts.scheme in ("http", "https") and listed
```